The `breakdown-to-next-report` skill, part of Anthropic's Claude for Manufacturing plugin, lists four example phrases in its description that signal when it should be used: "run the breakdown chain," "a machine went down," "diagnose this and get it into the report," and "breakdown to next report." Each calls for the same work, which is to diagnose a stopped machine and carry the diagnosis and its downtime into the next morning's production report.